Bash-style editing keys reached the Claude Code prompt over two releases. In 2.1.238, Ctrl+W gained the option of deleting back to the previous whitespace. In 2.1.239, the word keys followed: punctuation separates words, Alt+F and Ctrl/Option+→ stop at a word's end, and Alt+D deletes up to that point, with Ctrl+Y pasting the text back. These behaviours are opt-in, because the default value `"classic"` is unchanged. They are turned on by giving the value `"readline"` to the `keybindingFlavor` setting.